The same delegation guidance appears twice in a brewery's recipe-development agent: once in the tool that launches helpers and again in the notice that switches on careful mode. After a few edits the two copies disagree.

Claude Platform's Python orchestration mode example keeps the detailed instructions in one place. The mode is a session switch for parallel subagent work, and its reminders are brief on purpose: they flip the mode and point to the description of Workflow, the fan-out tool.

```python
MODE_ENTER = (
    "Orchestration mode is on: optimize for the most exhaustive, correct answer rather than "
    "the fastest one. Use the Workflow tool on every substantive task, sized to the problem's "
    "natural decomposition rather than the maximum the tool allows. See the Workflow tool's "
    "description for standing consent, granularity guidance, and quality patterns. Work solo "
    "only on conversational or trivial turns."
)
```

Consent, granularity and quality patterns are named here without being spelled out. The string goes out once as a mid-conversation system message, on a model and platform that support those.